**Exercise: find what's unnecessary and what's missing (Amazon Bedrock, end customer without EFS)**

*Setup.* A company resells a writing assistant built on Claude through Amazon Bedrock, and it is an Enterprise Frontier Safeguards (EFS) platform. EFS keeps retained prompts and responses in customer-controlled storage. A new end customer doesn't use EFS and wants a Claude Fable model in `us-east-1`. A teammate lists these tasks:

1. Create a user profile, the record that identifies the end customer to Anthropic, and include the attestation.
2. Create a Bedrock project for the customer.
3. Send both the profile ID and the project ID on each request.

Which tasks change, and what did the list leave out?

*Solution.* Task 1 shrinks: the profile is still created, but without the attestation. Task 2 goes away, since end customers without EFS don't need a project. Task 3 keeps only the profile ID, as in this Python call with the Anthropic SDK's Bedrock client:

```python
from anthropic import AnthropicBedrock

client = AnthropicBedrock(aws_region="us-east-1")

message = client.messages.create(
    model="us.anthropic.claude-fable-5-2",
    max_tokens=128,
    messages=[{"role": "user", "content": "Hello"}],
    user_profile_id="uprof_011CZkZCu8hGbp5mYRQgUmz9",
)
```

No `X-Amzn-Bedrock-ProjectIdentifier` header is sent.

The missing task comes from the model choice. Serving Claude Fable models or Claude Opus 5.6 to end customers without EFS requires the platform to set its account's retention mode first:

```bash
aws bedrock put-account-data-retention --mode aws_review --region us-east-1
```

One run covers `us-east-1`. A platform that uses more Regions runs the command again for each of them.

*Follow-up.* Who holds and reviews this customer's requests if they are retained? Amazon does both.